A Claude API response may show that the executor model asked for the advisor and got no result back: the advisor's `server_tool_use` block is there, with no `advisor_tool_result` to pair with it. With the beta advisor tool, where a higher-intelligence model guides the executor mid-generation, this means the advisor call is pending. One way a response ends in this state is a paused turn, marked by the `stop_reason` value `"pause_turn"`.